A webhook endpoint receiving MCP (Model Context Protocol) events needs to know that a delivery is not fake, and a gateway may also need to know which server sent it. The first question is answered by checking the per-subscription HMAC, Standard Webhooks `v1,`, before any processing. A shared secret cannot answer the second, so a server may also sign asymmetrically, with its public key tied to its trusted origin. SEP-3415, the Events extension (created 2026-10-05), makes that second scheme, `v1a,`, optional.